**Q: Okay, say I've found an animated background I like in the Backdrop plugin's gallery. How do I actually get it showing in Claude Desktop, and where will it appear?**

With Backdrop, the BasaltLabs plugin in the Claude marketplace, there are two steps. First you pick an animated background from the gallery. Then you paste the command that belongs to that background. After that, the background moves behind your chat in the Code tab of Claude Desktop. The plugin's listing puts it in one line: "Pick one, paste its command, and it moves behind your chat in the Code tab." So the Code tab is the place to look once you have pasted the command.